**Q: Claude Agent SDK, defining a custom tool. What's the entry point and what does it need?**

In Python, use the `@tool` decorator. In TypeScript, call the `tool()` helper. Either way you supply four arguments:

1. **Name**: the unique identifier Claude calls the tool by.
2. **Description**: what the tool does.
3. **Input schema**: the arguments the tool accepts.
4. **Handler**: the async function that runs when Claude calls the tool.

The two languages differ in where the handler goes. With Python's decorator, the name, description and schema sit inside `@tool(...)` and the decorated function serves as the handler. With TypeScript's `tool()`, the handler is passed as the fourth argument after the schema.